**If someone runs `terraform destroy` by accident in our Enterprise Frontier Safeguards directory, do we lose the bucket and key?**

Not while their blocks are still in the file. The Enterprise Frontier Safeguards (EFS) setup marks the KMS key, the S3 bucket, its settings and its policy `prevent_destroy`, so Terraform refuses any plan that deletes or replaces them, `terraform destroy` included.

The real hazard is editing: delete one of those blocks and the next apply destroys what it described. To keep the resources but stop managing them, first run `terraform state rm` on each one. For the key and the bucket:

```bash
terraform state rm aws_kms_key.retention
terraform state rm aws_s3_bucket.retention
```

Repeat this for each settings resource and the policy.